Underlord, the AI agent in Descript's video editor, received major updates in January 2026. With that release, Descript assigned Claude models by customer type. Claude Sonnet 4.5 was the default model for self-serve users, while enterprise customers got Claude Opus 4.6. Underlord automates complex edits that Descript users would otherwise make manually.